After a deployment, a QA tester named Luis is asked whether the new server settings for HD meetings actually took effect in the browser. The Zoom plugin's SharedArrayBuffer guide gives two checks for a Zoom Meeting SDK Web app, which he can paste into the browser console:

```javascript
// Check if SharedArrayBuffer is available
console.log('SharedArrayBuffer:', typeof SharedArrayBuffer === 'function');

// Check cross-origin isolation
console.log('Cross-Origin Isolated:', window.crossOriginIsolated);
```

The first expression, `typeof SharedArrayBuffer === 'function'`, tells him whether SharedArrayBuffer, the shared-memory API that Zoom uses for advanced features, is available. The second, `window.crossOriginIsolated`, reports whether the page is cross-origin isolated, the condition that SharedArrayBuffer requires. Together they cover both the API and its prerequisite.